**Which single header value is the key to the dream endpoints? Just need the string.**

It's `dreaming-2026-04-21`. In Claude Managed Agents, a dream is an asynchronous job that takes a memory store and 1 to 100 sessions and outputs a reorganized memory store, and the dream endpoints require that beta header. A request that carries `managed-agents-2026-04-01` and nothing else does not get access to dreams; that value is the one session calls use. Dreams are in research preview on the Claude API, and you can request access at https://claude.com/form/claude-managed-agents. When you go through the SDK, it sets the right header on each call.